**Who sets the model schedule for Google-managed Claude**

Google is the party that sets lifecycle dates for the models served by Claude Models on Google Cloud (Google managed), its Claude offering within Agent Platform. Those dates are not tied to the Claude API schedule and can differ from it. A model's current retirement date appears on Google Cloud's Anthropic Claude models on Agent Platform page, while Anthropic's Model deprecations page explains what Deprecated and Retired mean.